The term simple compaction describes a Claude API request made of a summary and the new turn, with nothing older than the summary replayed. It avoids three breaks of preserved thinking's prefix check, the test that the conversation ahead of a replayed `thinking` block has not changed: `rolling_truncation`, `tail_kept` and `compaction_summary`. Each of those arises when history is cut or summarized on the client while some earlier turns are still resent. Server-side compaction and context editing are alternative remedies for the same three breaks.